A walking tour guide named Tomás sells places through Ticket Tailor. This month he wants to add a Saturday outing, change the details of another, and drop one that clashes with a street closure. He asks whether the ticketing plugin he added to Claude has anything for that.

The Ticket Tailor plugin for Claude manages event occurrences with five listed tools. Three of them make changes: `event_occurrence_create`, `event_occurrence_update` and `event_occurrence_delete`. The other two retrieve information: `event_occurrence_by_id_get` and `event_occurrences_get`.

By name, the create tool fits the added Saturday, the update tool fits the changed outing, and the delete tool fits the dropped one. The two get tools differ in that one is named for a lookup by ID and the other for occurrences in the plural. All five appear on the plugin's page in the Claude marketplace.